**What actually clones a session's repositories, and how do I know when it fails?**

*I'm about to replace the sandbox image for self-hosted Claude Managed Agents with our own and want to avoid surprises.*

The `cma-with-repositories` script does the cloning. When you build your own sandbox image, make it run that script before the worker, which is the process that runs tools such as `bash`. As for failures, a clone that fails produces a `session.error` event in the session, and the event names the cause that you need to fix. That gives you a two-step check for a missing repository: look for `session.error` first, and if there's none, verify that your custom image runs `cma-with-repositories` ahead of the worker.